When extra control over memory curation matters, a custom build can stand in for the built-in Dreams of Claude Managed Agents, the research preview feature on the Claude API that reorganizes an agent's memory store. In a custom build the timing, the selection of transcripts, the handling of those transcripts, the prompts and the models are all the developer's decisions. The Claude Cookbook shows how to construct one in its recipe "Dreaming with a dynamic workflow".